**How to turn on file uploads in the browser toolset (TypeScript SDK)**

The `file_upload` member of `browser_toolset_20260801`, part of the Anthropic TypeScript SDK's beta helpers, lets the page the model is browsing read files from the browser host. There are two safe choices: keep the member off, which is the default, or enable it together with a `filePolicy`. These steps cover the second choice.

1. Implement `file_upload` in your driver class, called `MyBrowser` below.
2. Create the upload roots, the directories that uploads may come from. A root that does not exist grants nothing. Any symlink inside a root has to be relative and stay within that same root.
3. Remove write access to the roots from everything the model can reach. The path check happens once, before the driver opens the file.
4. Mount the roots at identical paths in the browser's container. `BetaNodeFilePolicy`, the `filePolicy` that ships with the SDK, evaluates paths on the machine running the SDK.
5. Construct the driver with the member enabled, a `confirm` function (the approval callback asked before every call) and the policy.

```ts
import { BetaNodeFilePolicy } from '@anthropic-ai/sdk/helpers/beta/toolsets/node';

const browser = new MyBrowser(backend, {
  configs: { file_upload: { enabled: true } },
  confirm,
  filePolicy: new BetaNodeFilePolicy({
    uploadRoots: ['/task/uploads'],
    uploadDocumentIds: ['file_011CNha8iCJcU1wXNR6q4V8w'],
    downloadDir: '/task/downloads',
  }),
});
```

Here `backend` is whatever reaches your browser, such as a DevTools client. The `uploadDocumentIds` array names the Files API documents that the model may attach. The `confirm` function is mandatory, since `file_upload` cannot be enabled without one, and it should ask a person to approve each upload.